A GitHub Enterprise (GHE) configuration's instance hostname cannot change, yet the Compliance API record of an update to that configuration may still show it so that readers can tell which instance is involved. Unlike `port` or `display_name`, which hold new values when those settings changed, this contextual value has no `previous_` counterpart. It is the `hostname` field of the `ghe_configuration_updated` activity in `GET /v1/compliance/activities`.